**The `spellcheck` setting in Claude Code**

`spellcheck` is an optional setting that Claude Code added in version 2.1.235, released on August 18, 2026. It underlines misspelled words in the prompt input as you type. The checking is done with a spell checker that you have installed on your machine, which can be `aspell`, `hunspell` or `ispell`.